When you check an architecture against Claude Models on Google Cloud (Anthropic managed), three dependencies need to be flagged as unavailable: one related to MCP, one to billing, and one to authorization. A design that relies on any of them can't use it on this offering. They are MCP tunnels, linked billing, and workload authorization grants, and the last two are beta features.